**I'd rather click than script. Can I set up all of my Claude organization webhooks in the Claude Console and skip the API?**

Not all of them. The Claude Console handles organization webhook endpoints (URLs where Anthropic sends events about your organization) for some event types only. The other route is the Admin API, where endpoints are created and managed under this path:

```
/v1/organizations/webhooks
```

So if the Console doesn't offer the event type you want, use the Admin API. An Admin API key can make every endpoint management request there. Organization webhooks are in beta on the Claude API, with the beta header `webhooks-2026-10-07`, and they must be turned on for your organization, or requests return a `404`.